**Q: HubSpot base URL and auth for social-content-engine staging?**

For HubSpot social staging, the social-content-engine skill in Anthropic's Small Business plugin uses the base URL `https://api.hubapi.com` and authenticates with a Bearer token. That token can come from OAuth 2.0 or be a private app token. The endpoints that the skill calls, such as `POST /marketing/v3/campaigns` for creating a campaign and `POST /marketing/v3/social/posts` for staging a post, are paths under that base URL. Credentials alone are not enough: the skill states that this staging path also requires HubSpot Marketing Hub Professional or higher.